The `create` method under `client.beta.sessions` opens a Claude Managed Agents session from Ruby, using an agent and an environment that were both created earlier. In the call below, `agent:` takes the typed hash form that carries the agent's ID and version, and `environment_id:` names the environment. The call also enables `async_tools` and gives the session a title. The returned object exposes the new session's ID as `session.id`.

```ruby
session = client.beta.sessions.create(
  agent: {type: "agent", id: agent.id, version: agent.version},
  environment_id: environment.id,
  async_tools: {type: "enabled"},
  title: "Quickstart session"
)
puts "Session ID: #{session.id}"
```